**The `system` parameter of Create Agent**

`system` is an optional body parameter of the Claude API's Create Agent endpoint (`POST /v1/agents`), which creates a Managed Agents agent. It sets the agent's system prompt and takes either a string or null. The size limit is 400,000 bytes of UTF-8 text, so it is measured in bytes, not characters. Because the endpoint is in beta, the request needs `managed-agents-2026-04-01` in its `anthropic-beta` header.

```json
{
  "system": "You review pull requests and summarize the changes."
}
```